**Five font choices that signal a default**

When a generated site uses Inter, Roboto, Arial or a system font, it has picked from a group that Anthropic's sample design prompt calls overused. A fifth, Space Grotesk, is called out separately as an example of a choice that Claude keeps landing on from one generation to the next. The requested alternative is distinctive type that is beautiful, unique and interesting and that lifts the frontend's look. These instructions belong to the `<frontend_aesthetics>` system prompt sample, which accompanies Anthropic's frontend guidance for Claude Opus 4.5 and Claude Opus 4.6.